An interface delivered by a Model Context Protocol server has to run inside a sandboxed iframe, with no option to skip the sandbox, and the messages it trades with the host can be audited. These two properties together make up the security model of the MCP Apps extension in the design that SEP-1865, created on 2025-11-21, preserves as a historical record.